**Plugins still run, but a private marketplace has stopped updating**

A Claude Code user may notice that plugins from a private marketplace work normally yet never pick up new commits, even with background auto-update on. If the remote is HTTPS, one cause is a git credential helper that would have to ask the user for a credential. Prompts aren't possible in the background, so the update fails quietly, the marketplace checkout is kept, and plugins run from their last synced state. Signing in to the helper first, so that it stores a credential for the host, addresses this cause.